**Producing a timeline of one agent's work after the fact (Python)**

A timeline of what one agent did in a Claude Managed Agents (beta) session needs every past event of its thread. Streaming is the wrong tool for that, since a thread's stream doesn't replay earlier events. A loop that prints each event's type beside its `processed_at` value builds the timeline, and in the Python SDK it iterates over `client.beta.sessions.threads.events.list`:

```python
for event in client.beta.sessions.threads.events.list(thread.id, session_id=session.id):
    print(f"[{event.type}] {event.processed_at}")
```